Changing which customer-managed key (CMEK) protects your traffic on Claude Platform involves two steps: create a new workspace with the new key, then move traffic into it. The CMEK is an encryption key kept in your AWS KMS, Google Cloud KMS, or Azure Key Vault. An existing workspace can't take the new key, because its attachment is permanent and can be neither detached nor swapped. Rotating material within the same key is different and needs no Claude Console change.